**Copilot Money in the Claude marketplace: an overview**

Copilot Money is a personal finance app that brings spending, budgets, investments, and net worth together in one place. It has a listing in the Claude marketplace at claude.com/marketplace/plugins/copilot-money, where a connector can be added to Claude. The listing carries the tagline "Your money, organized." A connector, in this sense, is a link that lets Claude draw on data held in another service.

The company gives a reason for offering it. Copilot Money says it believes people should be able to see their own financial data wherever they choose, and it says the connector makes that seamless.

In practice, a connected user asks questions and receives answers pulled from their own Copilot Money data. Typical questions cover how much went to dining last month, which subscriptions renewed this week, how spending is tracking against a budget, and which way net worth is trending.

One limit shapes everything else. The connector is currently read-only, meaning it can view Copilot Money data but cannot change transactions, categories, or budgets. A user can ask Claude how a budget is going, but cannot have the connector edit that budget.

Pricing is simple: anyone with a Copilot Money subscription gets the connector as part of it, with no extra cost.